**Q: Is there anything in Claude for Financial Services for onboarding paperwork?**

There is one agent for it, the KYC Screener (KYC stands for know your customer). It is the only entry in the "Operations & onboarding" group of the `anthropics/financial-services` repository. The KYC Screener does three things: it parses onboarding documents, runs the rules engine and flags gaps. It does not approve onboarding. The repository's README lists onboarding approval among the actions its agents do not take, and says every output is staged for human sign-off.